**A wine cellar app that stopped reading labels**

Ottilie's cellar-tracking app passes Claude a link to each bottle photo through the Messages API. One morning every call fails with the error code `organization_media_urls_disabled`, although the links still open in a browser.

That code means an admin has turned off the organization's **Allow images and PDFs by URL** setting, and the request held an image or PDF with a `url` source. The setting has no effect on base64-encoded sources or on a `file_id` from the Files API, so either one still gets the photo to Claude. With the Python SDK, she embeds the bytes as base64:

```python
import base64
import anthropic

with open("label.jpg", "rb") as f:
    data = base64.b64encode(f.read()).decode()

client = anthropic.Anthropic()
message = client.messages.create(
    model="claude-opus-5-6",
    max_tokens=1024,
    messages=[{
        "role": "user",
        "content": [
            {"type": "image", "source": {
                "type": "base64", "media_type": "image/jpeg", "data": data}},
            {"type": "text", "text": "Read the producer and vintage."},
        ],
    }],
)
```